Too few people with the skills to put AI to work, and too few tools built specifically for how nonprofits operate: these were the two obstacles, apart from cost, that nonprofits identified as standing in the way of AI adoption. The finding is Anthropic's report of what nonprofits told it, given on October 26, 2026, when the company released its Claude for Nonprofits plugin.